Two ways of reaching Claude through AWS price geography differently, and so do two ways through Google Cloud. Amazon Bedrock and Claude Models on Google Cloud (Google managed) are operated by partners, who keep their own regional pricing. Claude Platform on AWS and Claude Models on Google Cloud (Anthropic managed) follow the first-party Claude API, where US-only inference on Claude 4.6 and later models costs 1.1x. Claude in Microsoft Foundry charges that factor for US Data Zone Standard deployments. The 1.1x factor is the data residency multiplier.